**Q: Still on `claude-sonnet-4-6`. Must I upgrade to a newer model to get strict tool use?**

No upgrade is needed. `claude-sonnet-4-6` supports strict tool use, the Claude API feature in which `strict: true` on a tool makes its inputs follow your JSON Schema. The full set of supported models, by family:

- **Fable:** `claude-fable-5-2`, `claude-fable-5-1`, `claude-fable-5`
- **Mythos:** `claude-mythos-5-2`, `claude-mythos-5-1`, `claude-mythos-5`, `claude-mythos-preview`
- **Opus:** `claude-opus-5-6`, `claude-opus-5-5`, `claude-opus-5`, `claude-opus-4-8`, `claude-opus-4-7`, `claude-opus-4-6`, `claude-opus-4-5-20251101`
- **Sonnet:** `claude-sonnet-5-6`, `claude-sonnet-5-5`, `claude-sonnet-5`, `claude-sonnet-4-6`
- **Haiku:** `claude-haiku-5-5`, `claude-haiku-4-5-20251001`

Anthropic publishes separate structured outputs guidance for Claude 5.5 and earlier models, so read that guidance when you use one of them.